On his first Monday, a new sales analyst named Kofi opens his company's AI assistant and finds a checklist from a teammate: connect the customer database, approve access, connect the ticket tracker, approve again, and repeat for four more services. He asks IT why his work login isn't enough.

That chore is what SEP-990 targets for end users. It is a Model Context Protocol (MCP) proposal created on 2025-06-04, now Final, and its extension removes the need to manually connect and authorize the MCP client to individual services within the organization. The user logs in to the client through the company's identity provider (IdP), and the client then performs the token exchanges that yield an MCP access token.

Kofi benefits only under an enterprise IdP and with a client that opts in. SEP-990 is a historical record; the current MCP specification and changelog are authoritative.